On a new laptop, a market researcher finds that the command-line tool she relied on is missing, she is not logged in, and she cannot remember how much is left on her account. She uses the Parallel plugin for Claude, and one of its included skills handles all three problems. The `parallel-cli-setup` skill is described in one line: "Install or upgrade the Parallel CLI, authenticate, and check the account balance." CLI stands for command-line interface. On the new machine she needs the install step, then authentication, then the balance check. A colleague who already has an older copy of the Parallel CLI would turn to the same skill for the upgrade. The setup is relevant to her work because the plugin's CLI skills add data enrichment, FindAll and web monitoring.